A medical affairs manager is assembling a document whose inputs are scattered: some files sit in a folder on her laptop, others live in the company's systems, and the published papers are online. The job takes many steps, and she is tired of copying material between windows.

Claude Cowork is meant for this shape of work. It is a desktop application, running in the Claude desktop app, where Claude works across local files and connected systems to complete multi-step document projects. Anthropic's Claude Science product guide names Benchling, Veeva, Microsoft 365 and PubMed among those connected systems. For life sciences organizations, the guide lists the primary users of Claude Cowork as medical writing, clinical operations, regulatory and medical affairs teams, so her role is one that it names directly.